**Why merging "still running" text with a final result backfires**

With async tools on the Claude Messages API, Claude may call `wait`, its tool for pausing until a result arrives, when it should report a finished job. One cause follows a response left out of `messages`, such as an empty one. The last `user` message still holds the call's first running result, and the application merges the final output into it. That combined block is accepted by the API, yet its claim that work continues can mislead Claude. Swap in a block that has only the final result, and carry over the job ID or whatever else identifies the work.